The team behind a genealogy research assistant is about to add a `password` line beneath `username` in its agent server's settings file. That is the wrong home for it.

A self-hosted Claude Managed Agents server reads the password for its SMTP (outgoing mail) server from the environment variable `CMA_MAIL__PASSWORD`. On Docker Compose, the variable goes in `.env`:

```text
CMA_MAIL__PASSWORD='your-password'
```

On Kubernetes, it becomes a key in the `cma-server-keys` Secret. If `server.secretName` is set, that Secret is the one to use, and a values file with `earlierNames: true` means the earlier object names apply.

Some SMTP servers need no sign-in. In that case the team removes `username` and sets no password. Setting just one of the two leaves the server unable to send email. A restart follows the change.